Hive inspection records from a beekeeping co-op have already been uploaded as a CSV. Now the developer wants to write instructions such as "read the inspections file", and she needs the file to be at a location that she chose when the run starts.

A Managed Agents session on Claude Platform mounts uploaded files through its `resources` array. In the TypeScript SDK, under `client.beta`, the file entry shown here has three fields. `type` is `"file"`. `file_id` is the `id` that the upload returned. `mount_path` is the path for the mount, for example `"/data.csv"`.

```typescript
import fs from "fs";

const file = await client.beta.files.upload({
  file: fs.createReadStream("data.csv"),
});

const session = await client.beta.sessions.create({
  agent: { type: "agent", id: agent.id, version: agent.version },
  environment_id: environment.id,
  async_tools: { type: "enabled" },
  resources: [{ type: "file", file_id: file.id, mount_path: "/data.csv" }],
});
```

Note that `file_id` takes `file.id` and not the local file name.